**`getHeaderLine()` on Claude API PHP responses**

`getHeaderLine()` reads a response header from the HTTP response that `->raw` returns in the Claude API PHP SDK. Rate limit headers such as `anthropic-ratelimit-requests-remaining` and `anthropic-ratelimit-tokens-reset` are read this way. When the call ends in an error, the headers are read from the exception's `$e->response`.

```php
$response = $client->messages->raw->create([
    'model' => 'claude-opus-5-6',
    'maxTokens' => 1024,
    'messages' => [['role' => 'user', 'content' => 'Hello']],
]);

echo $response->getHeaderLine('anthropic-ratelimit-requests-remaining'), "\n";
echo $response->getHeaderLine('anthropic-ratelimit-tokens-reset'), "\n";
```